**Q: The related-skills-surfacer didn't say anything after my task. Doesn't that mean it's broken? Surely it would tell me if it found nothing.**

Silence is the intended result when there is no strong match. The related-skills-surfacer skill in the claude-for-legal legal-builder-hub plugin tells Claude to surface a community skill only if the match is strong. It treats weak matches as noise and states the tradeoff plainly: "Better to surface nothing than to annoy." When nothing clears that threshold, the instruction is to produce no output and not to announce "I found nothing." Hearing nothing is therefore consistent with the skill having run and found no strong match.